**Decision Guide: Building on Claude Platform**

Claude Platform is Anthropic's offering for developers who use the Claude API to build AI-enabled products, services and agents. A team starting on it faces two choices.

**Which layer fits the project?**

- For full control over every layer of an integration, start with primitives, the building blocks that include the Messages API and tools.
- For shipping production-grade agents, look to harnesses and infrastructure, the layer that includes Claude Managed Agents.
- For deploying and managing agents across an organization, use the layer that Anthropic calls the operating system, whose controls include authorization, governance and observability.

One customer story illustrates the middle layer. A large North American software company using Claude Managed Agents said, "We saw 12 hours of prototyping work collapse into about 20 minutes." Anthropic's enterprise solutions page reported a 97% reduction in prototyping time for that company, along with 30+ concurrent agent tasks from a single task board.

**Build independently or ask for support?**

Building on your own suits a team that is served by:

- access to all Claude models
- usage-based tiers and pay-as-you-go pricing
- automatically increasing rate limits
- self-serve deployment through the Claude Console
- prompting guides and developer docs

Contacting Anthropic's sales team is the path for a team that needs any of these:

- custom rate limits
- billing via monthly invoices
- Anthropic-supported onboarding
- prompting support or deployment support